After switching to the new copy of Anthropic's example agent server, a site reliability engineer carried over her old settings unchanged, including a short secret she had picked long ago. The web-facing server will not start, and she needs to find out why.

Two things about the bearer token differ in the claude-quickstarts version of the Managed Agents MCP server. The variable holding the token is now `MANAGED_AGENTS_MCP_TOKEN`; it replaced `CMA_MCP_TOKEN`, the name used by the old `cma-mcp` version in anthropics/claude-cookbooks. The token also has to be at least 32 characters long, or the HTTP server refuses to start.

Her fix is to rename the variable and supply a long enough value:

```
MANAGED_AGENTS_MCP_TOKEN=<a token of at least 32 characters>
```

Renaming alone is not enough when the old secret is shorter than 32 characters.